**Q: I left Artifacts off our `allowedMcpServers` list, so Claude Code's Artifacts server is blocked, right?**

Not since Claude Code 2.1.337 (December 4, 2026). That release changed `allowedMcpServers`, the allow list for MCP servers, so that it no longer blocked Claude Code's own Artifacts server. Omitting the Artifacts server from the allow list stopped being a way to shut it off.

Two controls continued to block it after the change: `deniedMcpServers`, the deny list for MCP servers, and your organization's Artifacts setting. An admin who relied on the allow list alone to keep the Artifacts server out should use one of those two instead.